During a spring cleanup, the workspace administrator of a consulting firm wants to shorten the role list in its Claude Enterprise organization. First he has to know which roles his team is able to edit or remove.

List RBAC Roles in the Claude API (`GET /v1/organizations/rbac_roles`, available to Claude Enterprise organizations only) answers that through each role's `source.type`. A role marked `"built_in"` is provisioned by Anthropic, and the organization's administrators cannot change or delete it. A role marked `"custom"` can be changed and deleted by the organization's administrators.

He therefore filters the `data` array for roles whose `source.type` equals `"custom"` and treats those as cleanup candidates. He matches `"custom"` exactly rather than excluding `"built_in"`, because more values of `type` may be added.